Macaly Cloud is a plugin listed in the Claude marketplace on claude.com. Its listing sums up the plugin in one line: "Build and publish websites and web apps, store data, and add user accounts directly from Claude." Those are its three areas of use: creating and publishing sites and apps, keeping their data, and giving them user accounts. All three are carried out from within Claude once the plugin is added.